**Three resource groups, three ways to check them**

When an organization webhook event (beta, Claude API) goes missing, the resource it described still holds the answer. A catch-up therefore reads resources directly, after confirming that the endpoint's `state` is `enabled`. The method differs by event group, and you check only the groups you use.

**User profiles are checked by listing.** Request your profiles by enforcement status. Presence in a list matters, and so does absence: a profile missing from those lists has no open enforcement action. Note that Anthropic doesn't send `user_profile.enforcement_action_opened` or `user_profile.enforcement_action_resolved`, although an endpoint can be created for them.

**Encryption keys are checked by validating.** List your customer-managed keys, then run a validation on every one. A `success` result settles the matter under two conditions: you received no event for that key, and Messages API requests aren't failing.

**Buckets are checked by reading two status fields.** For customer-owned storage, list your buckets and look at those that Anthropic's daily check covers. The status is a record of the latest check that reached a result, not a live test.

| Field | Warning sign | Action |
| --- | --- | --- |
| `status.healthy` | `false` | Take the same steps as when responding to a storage event |
| `status.last_checked_at` | More than 2 days old | Tell your Anthropic account team |

A bucket showing `status.healthy` as `true` with a `status.last_checked_at` from four days ago still needs a report, because the timestamp has passed the 2-day mark.